**Keep every message, send every message**

A list in the application's code holds each message of the exchange, both what the user wrote and what Claude answered. On every request, that full list goes to Claude, not only the newest question. These two practices, keeping the list manually and resending all of it each time, are what maintaining conversation context means in the Anthropic API, where each call is independent and carries no memory of previous ones.